# Design note: retention for Claude Agent SDK session transcripts (TypeScript)

**Context.** An application built on the Claude Agent SDK for TypeScript can keep session transcripts in a `SessionStore`, an adapter for an external backend. This note covers who removes old data when the store is based on one of the reference adapters, which are example code that is not maintained for production.

**Ownership.** The SDK deletes from a store only when two conditions hold together: the application calls `deleteSession()`, and the store implements `delete()`. Retention otherwise belongs to the operator, who implements a TTL, lifecycle policies or scheduled cleanup according to whatever compliance requirements apply.

**Local disk is separate.** Transcripts on local disk under `CLAUDE_CONFIG_DIR` are swept independently, under the CLI's `cleanupPeriodDays` setting. That setting is no substitute for a retention mechanism in the store.

**S3.** Lifecycle policies are the suggested mechanism. The adapter needs four IAM actions on the bucket or prefix: `s3:PutObject`, `s3:GetObject`, `s3:ListBucket` and `s3:DeleteObject`.

**Postgres.** The table grows without bound, so a retention job of the form `DELETE WHERE created_at < ...` is needed. Connection planning goes alongside it: the `pg.Pool` should be sized for the expected number of concurrent sessions and kept apart from request-handler code that holds connections.

**Redis.** Lists are unbounded, and a subclass can set a TTL with `EXPIRE` when one is needed. Eviction is not a retention strategy, because it drops session data silently. The server should run with `maxmemory-policy noeviction`, or the adapter should have a dedicated DB.